"Here's what's next" is the step of the `wrap-up` skill in anthropics/launch-your-agent where Claude picks 1–2 extensions from the v1/v2 plan, the written list of larger upgrades, choosing those that matter most for the founder's use case. The skill names standard candidates to weigh alongside what the plan already holds: delivery via a connector (Slack or email, gated with `always_ask`), a memory store if runs repeat themselves, wiring a mocked connector for real, and a generated interface. The rest of the plan stays written down.